The README of lua-lsp, the Lua language server plugin for Claude Code in Anthropic's anthropics/claude-plugins-official repository, closes with a "More Information" heading that holds two links. One goes to the Lua Language Server GitHub repository at https://github.com/LuaLS/lua-language-server. The other leads to the documentation, which is hosted at https://luals.github.io/.